**`client.beta.skills.delete()` in Python SDK 1.2.0**

`client.beta.skills.delete()` is the method that deletes a Skill in the beta Skills namespace of the Anthropic Python SDK. Version 1.2.0 (2026-08-27) changed it to delete the Skill together with all of its versions. Before that release, the call was refused while any version existed. Its return type also changed, from `SkillDeleteResponse` to `BetaDeletedSkill`.

```python
from anthropic.types.beta import BetaDeletedSkill  # was SkillDeleteResponse
```